**`session.status_idle` and tool calls that are already closed**

The `session.status_idle` event isn't guaranteed after every answer to a tool call in self-hosted Claude Managed Agents 0.20.0. When a client approves, denies, or sends a result for a call that has already closed, the repeated answer might be followed by no idle event at all. This behavior changed in 0.20.0, so clients that answer tool calls must not wait for the event in that situation.